# Walkthrough: one Stripe dispute in ChargebackDesk

Suppose a shop owner takes payments through Stripe, and one of those payments has been contested. The owner needs to respond while the deadline is still ahead. ChargebackDesk, a plugin whose Claude marketplace listing is at claude.com/marketplace/plugins/chargebackdesk, is offered for this job: responding to Stripe chargebacks and disputes, meaning contested payments, before the deadline. Going by what that listing describes, the owner's case would involve four steps.

1. **See the dispute.** The plugin lets the owner view each Stripe dispute, this one included.
2. **Gather evidence.** Material for the response comes from the owner's own records.
3. **Review the response.** The owner can read the response over.
4. **Send it.** According to the listing, the response leaves from ChargebackDesk's website, and either of two things can send it.

| Trigger | What sends the response | Where it is sent from |
|---|---|---|
| Tap | The user, by tapping | ChargebackDesk's website |
| Autopilot | Autopilot, which the listing names as the alternative to a tap | ChargebackDesk's website |

The two triggers differ in what sets off the sending, while the place of sending stays the same. The listing's own wording for this last step is "It is sent from our website, by your tap or Autopilot."